Viktor, a backend developer at an insurance startup, selected Opus by its short name in Claude Code and expected Opus 5.6. When he ran `/status`, an older version appeared.

A model alias, the short name such as `opus` or `sonnet` that stands in for a version number, can give an earlier version than the one listed for a provider. Viktor has three cases to check:

- On Amazon Bedrock, it can happen if he uses Mantle or if his region keeps an older version.
- Under organization restrictions, it can happen if his organization hasn't allowed the listed version.
- With fast mode, it can happen if he saved the `opus` alias and has fast mode on.

He uses the Anthropic API, so the Bedrock case doesn't apply. He checks whether fast mode is on, then asks his administrator which versions are allowed.